`threading.Event` gives a Python application one flag that all background workers can watch. In a loop for async tools on the Claude Messages API, where slow tool calls run on your side between requests, calling `set()` on the event tells the work to stop. Stopping has to include any child processes that the work started. The work also needs its own time limit, so that every call ends even when the flag is never set. This stand-in quits early once the event is set:

```python
import threading

stop = threading.Event()

def run_tests(package: str) -> str:
    if stop.wait(timeout=10):  # stand-in for the slow work
        raise RuntimeError("The test run was stopped.")
    return f"Output of the tests of {package}:\n227 passed, 1 failed (test_login)"
```